The Company Overview is called the most important part of the S&P Global plugin's Sales/BD (business development) tear sheet by its reference file. Claude is told not to paste in the Capital IQ (CIQ) company summary, which the reference says reads like an SEC filing and will lose a non-finance audience. The overview is instead rewritten as 3-5 sentences of plain prose. Those sentences cover what the company does, who its customers are, how it makes money, where it operates and what makes it distinctive.